A request that removes an organization member through the Claude API may carry a version string such as `2026-10-21`, though it is not required to. On the Remove User endpoint (`DELETE /v1/organizations/users/{user_id}`), that string travels in a header, and the header is defined as an optional string. The header's name is `anthropic-version`.